# Design note: removing deprecated fields from a Compliance API importer

**Context.** An importer copies activities from the Claude Compliance API endpoint `GET /v1/compliance/activities` into a reporting table. It currently reads three deprecated fields. This note sets out what replaces each.

**`user_id` on `extra_usage_spend_limit_created`.** The importer writes this value into a column called "limited member". That mapping is wrong. The activity records that a usage credit spend limit was created, and its deprecated `user_id` is the tagged ID of the admin who took the action, not the target member. The importer will store `spend_limit_id` instead and use it to look up the target member.

**`filename` on `claude_file_uploaded`.** This activity records a file upload, and its `filename` is no longer populated. The feed now supplies the object ID only, and the name is resolved through the Compliance API. The importer will key each row on `claude_file_id`, a required field with values like "claude_file_01HX...", and resolve the name as a separate step. It will also store the optional `claude_project_id`, which is set when the file was uploaded to a project.

**`filename` on `claude_file_deleted`.** The deletion activity has the same deprecated, unpopulated field, but no lookup replaces it. After a file is deleted, its name can't be looked up. The required `claude_file_id` is what identifies the deleted file.

**Consequence for ordering.** Name resolution should run when the importer processes an upload. When a deletion arrives later, the importer joins on `claude_file_id` to any name it already saved. If it saved none, the row shows the file ID alone.